A podcast producer records panel discussions over Zoom and wants every voice delivered together as one plain sound feed he can pass to a transcription service. The example complete RTMS configuration in the partner-built Zoom plugin, part of Anthropic's knowledge-work-plugins repository, sets this up in the `audio` block of its `mediaParams` object:

```javascript
audio: {
  content_type: 1,  // RTP
  sample_rate: 1,   // 16kHz
  channel: 1,       // Mono
  codec: 1,         // L16 (PCM)
  data_opt: 1,      // Mixed stream
  send_rate: 20
}
```

Each `1` here is an option code. They select the RTP content type, a 16kHz sample rate, mono sound, the L16 (PCM) codec and a mixed stream containing all participants. The `send_rate` of 20 means 20ms intervals, the recommended rate. If the producer later wants stereo, RTMS supports it only with the Opus codec (4).